Revnu is a connector listed in the Claude marketplace, at claude.com/marketplace/plugins/revnu. Its listing sums it up in one line: "Your AI growth agent for GTM: marketing, sales, SEO, AI search, content, ads and launches." GTM stands for go-to-market, and SEO for search engine optimization. The connector links Claude to the Revnu agent so that Claude can hand it this kind of work.